**Scheduled tasks in Claude Code Desktop**

A scheduled task in Claude Code Desktop starts a new Claude session automatically, at a time and frequency that you choose. The feature is meant for work that comes around again and again: a daily code review, a dependency audit or update check, or a morning briefing that draws on your calendar and inbox.

Tasks come in two kinds, and the Desktop app's **Scheduled tasks** page lists both of them. Cloud scheduled tasks were formerly called routines, and some copies of the app still carry the earlier name. In those, the label **Routines** stands in for **Scheduled**, and **New routine** stands in for **New task**.

A *local task* runs on your own machine and has direct access to your files and tools. It does not need a session to be open, and it persists across restarts. Its limit is that it fires only while the app is open and the computer is awake. Local tasks require Claude Desktop 1.1.5368 or later.

A *cloud task* does not depend on your computer, so it runs even when the machine is off. Besides a schedule, a cloud task can start on an API call or a GitHub event.

The difference decides which kind suits a job. A review that must read files on your laptop belongs in a local task, provided the laptop is awake with the app open at the scheduled time. A job that should begin when a GitHub event arrives, or while your computer is shut down overnight, belongs in a cloud task.